**Q: I skimmed Anthropic's post "More ways to work with Claude: Sheets, Whiteboards, and Interactive Connectors." What did it actually launch, and why?**

The article announced three new artifact types, meaning things Claude builds with a team: Claude Sheets, Claude Whiteboards and Claude Data. It also announced an upgrade to interactive connectors, which make it easier to work in frequently used apps, and it said that Claude Meetings was coming soon.

Anthropic tied the launch to Claude Code. By its account, engineers using Claude Code went from manually coding line by line to describing ideas and reviewing what Claude built. Anthropic's stated goal was to bring that same shift to every team.